**Q: Working through "Claude with Amazon Bedrock" on Claude Academy. Do I call the re-ranking code myself after each search, and what does it take as input?**

You don't call it by hand. In that course, the re-ranker is a Python function that your retriever calls automatically after the initial hybrid search, which is the combined vector and BM25 search. Its signature is:

```python
def reranker_fn(docs, query_text, k):
```

Inside, it formats the documents in `docs` with their IDs, builds a prompt containing `query_text` (the user's question) and those documents, gets Claude's response, and returns the document IDs parsed from it. Those IDs are Claude's reordered list of the most relevant documents.